**I've maintained plenty of repos and like to know the toolchain up front. What made up the build system of the email-agent demo at 1.0.0?**

Three items made up the build system in version 1.0.0 of the email-agent demo in anthropics/claude-agent-sdk-demos, dated 2025-08-01: a TypeScript configuration, a Jest testing framework setup and an npm package configuration.

These lined up with the rest of the release, which was the initial version of the Email IMAP Search Script. The code was a TypeScript implementation with a class named `EmailSearcher`, and the test suite, which included unit tests for `EmailSearcher` functionality, was built with Jest.